The Claude API's bash tool comes with no automatic cap on output. Tool results are never truncated by the API, and a request that grows too large is rejected. The developer's application therefore cuts long output before returning it to Claude, for example with this Python helper:

```python
def truncate_output(output, max_lines=100):
    lines = output.split("\n")
    if len(lines) > max_lines:
        truncated = "\n".join(lines[:max_lines])
        return f"{truncated}\n\n... Output truncated ({len(lines)} total lines) ..."
    return output
```